**Limiting an agent to one country's or registry's sites**

A developer might hope to keep a research agent on every site ending in `.co.uk` with a single entry. Claude Managed Agents (beta header `managed-agents-2026-04-01`) rejects that entry, because `co.uk` is a registry suffix rather than a full domain. The same goes for `gov.uk` and for a top-level domain like `com`. Sites have to be named individually, for instance `example.co.uk`, within the limit of 64 domains per list. This holds whether the `web_search` or `web_fetch` list is `allowed_domains` or `blocked_domains`.